An install count of 241,800 appeared on one Claude marketplace plugin listing, at claude.com/marketplace/plugins/security-guidance. The number belonged to a plugin that reviews Claude-generated code for security problems through pattern-based warnings, an LLM-powered diff review on Stop, and an agentic commit reviewer. That plugin is Security Guidance.